**Prompt template for reviews across many directories**

*We auto-generate review requests for Claude's text editor tool, and the template currently says "Review my helper file". The codebase is spread over several folders. Anything to fix?*

Put the path in the template. When a task for `str_replace_based_edit_tool` involves multiple files, or files in different directories, the prompt should specify file paths clearly, and your codebase fits that description.

Compare the two requests:

- Less helpful: "Review my helper file"
- Better: "Can you check my utils/helpers.py file for any performance issues?"

The second gives the directory (`utils/`) along with the file name, and it also says what to look for. Have your template fill in the path of each file under review before the request goes to the Claude Messages API.